A platform lead named Yuki has a short wish list for Claude Code across her Claude Enterprise organization: no `curl`, no reading `.env` files, test runs allowed, a prompt before any deletion, and no way to skip permission checks.

Permission rules in Claude Code managed settings cover each item, and user or project settings cannot override them:

- `permissions.deny` blocks tools or commands org-wide, such as `Bash(curl:*)` and `Read(.env)`.
- `permissions.allow` explicitly allows trusted commands, such as `Bash(npm run test:*)`.
- `permissions.ask` requires user approval each time, such as `Bash(rm:*)`.
- `permissions.disableBypassPermissionsMode` set to `"disable"` prevents use of `--dangerously-skip-permissions`.

An Owner or Primary Owner can define these in the admin console under Organization settings > Claude Code > Managed settings, or IT can deploy them to devices as a `managed-settings.json` file.